**Questions and answers: limits written into the closing-checklist skill**

These answers concern the closing-checklist skill in the corporate-legal plugin of Anthropic's claude-for-legal repository, which maintains M&A closing checklists.

*Can Claude fill in an HSR or CFIUS waiting period from what it already knows?*
The skill forbids it: "Do not populate a timing assumption from memory." It explains that antitrust, foreign-investment and sector-specific approvals have mechanics, thresholds and timing windows that vary by jurisdiction and change. Claude is to research who files, when, what prompts a second request and the waiting period, citing primary sources and confirming they are current.

*Is there a standard test for a material adverse change (MAC) or material adverse effect (MAE)?*
Not according to the skill, which calls this framing negotiated. It says Delaware, New York and other jurisdictions differ on carve-outs and quantitative tests. Before flagging a potential MAC trigger, Claude must take the defined term from the purchase agreement and research how the governing law interprets that language.

*How are `blocking` and `severity` set on items handed over from diligence?*
Both are required handoff fields, alongside `item`, `category` and `source`. An item is blocking unless the agreement has a materiality qualifier. Severity (🔴, 🟠, 🟡, 🟢) is carried from upstream under the severity-floor rule in CLAUDE.md. The six categories are third-party consents, shareholder/board action, regulatory filing, release/termination, escrow/holdback and closing deliverable.

*What example does the schema give of an approval threshold?*
A 75% disinterested stockholder vote for §280G cleansing, with IRC §280G(b)(5)(B) as the sample statutory citation.

*May the skill read another matter's files?*
When matter workspaces are enabled, it may do so only if `Cross-matter context` is `on`; it loads the active matter's `matter.md` and writes to `matters/<matter-slug>/`. With workspaces disabled, the in-house default, it uses practice-level context.